**When a mid-session plugin change reaches its MCP servers**

Turning a plugin on or off during a Claude Code session affects the Model Context Protocol (MCP) servers that it bundles: they are connected or disconnected once the change applies. Sessions with no interactive terminal are the exception to watch. A newly enabled plugin's servers stay unconnected there, and a disabled plugin's servers are not disconnected, when `/reload-plugins` runs. In that kind of session the server changes take effect only in the next one.